When an agent task takes only a few calls, skipping one lookup removes a large part of what the user waits for. The multivariate test in the Claude latency optimization cookbook, published November 2, 2026, showed this: Opus 5.5 at low effort with fast mode finished its median task roughly half a second sooner once the first lookup was no longer needed. Over the Haiku 5.5, Sonnet 5.5 and Opus 5.5 settings, this change supplied most of the p50 improvement. The cookbook calls the technique prefetch.